The Claude Models API is suited to a recognizable group of questions about Claude models. It tells a developer what the context window of a given model is. It shows whether a particular model supports vision, thinking or effort. Read across all models, it reveals which ones support a chosen feature. The Models API also serves running programs: an application can query it and select a model by capability at runtime.